Every new terminal window forgets Omar's Claude key. He builds a crossword-clue generator, and he keeps the key in a note and pastes an export line whenever he opens a tab.

The `ant` CLI reads `ANTHROPIC_API_KEY` from the environment, so the fix is to set that variable in a place that lasts. On zsh, he appends the export to the shell's startup file and sources it:

```bash
echo 'export ANTHROPIC_API_KEY=sk-ant-api03-...' >> ~/.zshrc
source ~/.zshrc
```

On bash, the same two commands use `~/.bashrc`:

```bash
echo 'export ANTHROPIC_API_KEY=sk-ant-api03-...' >> ~/.bashrc
source ~/.bashrc
```

His Windows desktop needs `setx` in PowerShell:

```powershell
setx ANTHROPIC_API_KEY "sk-ant-api03-..."
```

On Windows he must open a new terminal before the change takes effect. The key itself comes from the Claude Console.